**Diagnosing a broken plugin MCP server by symptom**

If sign-in to a Claude Code plugin's Model Context Protocol (MCP) server keeps failing, the remedies are clearing cached auth tokens, authenticating again, inspecting token scopes and permissions, and confirming that environment variables are set. Missing tools point to confirming the connection, matching tool names exactly, running `/mcp`, and restarting Claude Code after a configuration change. A server that never connects needs its URL, network and authentication settings reviewed, and a stdio (local process) server must be running. These fixes come from plugin-dev's mcp-integration skill.